A team running a long-conversation research assistant built a usage chart during the beta of Claude API trace export. One panel sums the tokens spent on compaction and groups them by model. The team is now moving its setup off the beta and is going through each saved query to see what must change.

The Claude API emits OpenTelemetry spans, which are the units that make up a trace, and sends them to the team's observability platform. The old panel reads the model and token usage directly from `anthropic.compaction` spans. The migrated query should take those values from the `anthropic.model_request` spans nested beneath each `anthropic.compaction` span.

In practice, the query first finds the compaction spans, then selects the `anthropic.model_request` spans under them and reads model and token usage there. Filtering on `service.name` = `claude-platform` finds the API's spans in the observability platform.